An organization receiving Access Transparency events, Claude Platform's audit records of Anthropic personnel accessing its data, can check for tampering without relying on Anthropic's serving systems. Events are committed to a second record that is signed and can only be appended to. The commitment applies to events recorded after that record has been created for the organization. This independently verifiable record is the transparency log, which is in beta.